**No "Encryption keys" control after getting EFS access**

*We got access to Enterprise Frontier Safeguards this morning, and I can't find **Encryption keys** anywhere in the Claude Console. Should I open a support ticket right away?*

Not yet. Two checks come first. Confirm that you have the Organization Admin role, then open the **Data retention** page and make sure that **Organization** is selected there.

The point to escalate comes a day after you got access to Enterprise Frontier Safeguards (EFS). If **Encryption keys** is still missing by then, ask your Anthropic account team or [contact support](https://support.claude.com/en/articles/9015913-how-to-get-support). Since your access began this morning, run the two checks now and look again tomorrow before you raise it.